**Delulus Director plugin for Claude: it's only a connector, right? Nothing else bundled?**

No, the plugin has two listed parts. One is a connector that shares the plugin's name, Delulus Director, and connects to director.delulus.productions. The other is a component named `course-routing`, which is meant for Delulus Productions course work done with that connector. Because the plugin and its connector are both called Delulus Director, it is easy to take them for the same thing, but the Claude marketplace listing shows the connector and `course-routing` as separate items under "What's included." The plugin as a whole provides course guidance for students of the Delulus Productions filmmaking course.